To name a specific agent version when starting a Claude Managed Agents session, a developer sends an object in which `type` is `"agent"`, `id` is the agent's ID and `version` is a number:

```json
"agent": {"type": "agent", "id": "agent_abc123", "version": 1}
```

A shorter reference gives the ID alone, as a bare string:

```json
"agent": "agent_abc123"
```

Either value must point to an agent that has already been created. Under the `managed-agents-2026-04-01` beta, both are valid values for the `agent` field in the body of `POST /v1/sessions`.